On his first week as a business development rep, Tomás is told to build a lead list in Cowork with the Apollo plugin. He doesn't know whether he has to fill in a form or learn a filter syntax.

He needs neither. The Apollo plugin's `/apollo:prospect` skill is user-invocable, so he calls it himself as a slash command, and whatever he writes after it becomes the skill's argument, `$ARGUMENTS`. That text is his description of the ideal customer, in ordinary English. Two examples that the skill gives:

```
/apollo:prospect VP of Engineering at Series B+ SaaS companies in the US, 200-1000 employees
/apollo:prospect SDR leaders at companies using Salesforce and Outreach
```

The first names a title, funding stage, industry, country and size range. The second names a role and the tools the target companies use.